A weekly agent job in Claude Managed Agents (beta) produced no session, and the developer wants the reason. Each trigger attempt of a scheduled deployment leaves a `deployment_run` record, and a failed one states its cause in `error.type`. Values such as `agent_archived_error`, `environment_archived_error`, `session_rate_limited_error` or `vault_not_found_error` can appear there, among others. To pull only those failed records, request `GET /v1/deployment_runs?deployment_id=...` with `has_error=true` and read through the paginated results. That endpoint is the ListDeploymentRuns operation.